Before renewing a budget line, a finance partner to a software department asks what visibly changes in developers' daily output once they have AI help. She wants observable behaviors from a named company.

Anthropic's customer case study "Deepening risk expertise through AI" describes three at Travelers, where Claude assistants and Claude Code are in use. Travelers teams are writing more code. They are committing code more frequently. They are also merging code into Travelers' environment faster. The three changes cover volume, frequency and speed, in that order. The speed of merging also appears in the case study's results, which list a 50% reduction in time to merge code.

She records the three changes in her notes as outcomes that Anthropic reported for Travelers and takes them to the engineering director as possible things to watch in their own department.